For verbose output while debugging, the act tool takes a `-v` flag, shown here with the Anthropic API key supplied through `--secret`:

```bash
act push -v --secret ANTHROPIC_API_KEY="$ANTHROPIC_API_KEY"
```

Runtime issues are tracked down by reading the GitHub Actions logs, and during development `console.log` serves for debugging. All three techniques are listed under Debugging in the CONTRIBUTING.md of Claude Code Action, found on GitHub at anthropics/claude-code-action.